Where should it run? A vendor of e-learning software is picking cloud hosts for a Claude Opus 5.5 quiz-authoring assistant, whose `grade_answer` tool needs a new schema whenever the teacher changes question format partway through a chat.

That need maps to a beta capability of mid-conversation tool changes: a `tool_addition` block, on an appended system message, whose `tool` is `{"type": "tool_definition", "definition": {...}}`. It replaces the earlier definition of the same name. It requires the header `inline-tools-2026-09-15`, and four platforms support it:

- the Claude API
- Claude Platform on AWS
- Claude Models on Google Cloud (Anthropic managed)
- Microsoft Foundry

Bedrock Mantle and Vertex have only `mid-conversation-tool-changes-2026-07-01`, which adds and removes tools by reference and cannot redefine one. A deployment there keeps the text of `grade_answer` frozen for each conversation and ships revised text in a new one.